**How to Fix Common Problems in a Zoom Cobrowse Form Session**

Co-browsing lets a support agent view a customer's web form and guide the customer through it live. The Form Completion Assistant use case in the partner-built Zoom plugin (anthropics/knowledge-work-plugins) builds this on the Zoom Cobrowse SDK. It names three common challenges with a solution for each, plus a practice for protecting what the customer has typed.

**1. The customer refreshes the page mid-session.** Implement auto-reconnection.

**2. The agent can't see validation errors.** Add visual indicators that aren't masked. Masking hides sensitive fields from the agent, and the suggested code puts a class on the field's parent element:

```javascript
field.parentElement.classList.add("has-error");
```

**3. A multi-page form loses the session.** Turn on session persistence across page navigation:

```javascript
const settings = {
  multiTabSessionPersistence: {
    enable: true
  }
};
```

**4. Preserve the customer's progress.** Save the form state before assistance begins, then restore it on page reload:

```javascript
function saveFormState() {
  const formData = new FormData(document.getElementById("loan-application"));
  localStorage.setItem("form_draft", JSON.stringify(Object.fromEntries(formData)));
}

function restoreFormState() {
  const saved = localStorage.getItem("form_draft");
  if (saved) {
    const data = JSON.parse(saved);
    Object.entries(data).forEach(([name, value]) => {
      const field = document.querySelector(`[name="${name}"]`);
      if (field) field.value = value;
    });
  }
}
```

`saveFormState` reads the loan application form into a `FormData` object, converts it to JSON and stores it under the key `"form_draft"`. `restoreFormState` parses that draft if one exists, looks up each field by its `name` attribute and sets the field back to its saved value. A saved name with no matching field on the page is skipped.